Campaign logs in a tabletop role-playing companion get long, so the app packs in as many past sessions as will fit, using sizes saved when it ran on Claude Opus 4.6. The developer is about to change the model name to Claude Fable 5.2 and keep the saved sizes.

Those saved sizes would run too low. Claude Fable 5, 5.1 and 5.2 and Claude Mythos 5, 5.1 and 5.2 use the tokenizer introduced with Claude Opus 4.7, which counts roughly 30 percent higher, depending on content, than models before Opus 4.7. Old counts should not be reused for cost estimates or for judging context window fit, meaning whether a prompt stays within what the model accepts. The token counting endpoint recounts each log under the planned model ID, here in Python:

```python
import anthropic

client = anthropic.Anthropic()
session_log = "Session 12: the party reaches the flooded mine."

response = client.messages.count_tokens(
    model="claude-fable-5-2",
    messages=[{"role": "user", "content": session_log}],
)

print(response.json())
```